**I saw that Claude Managed Agents has some HIPAA-related prerequisite. I figure that only concerns Anthropic's cloud sandboxes, and self-hosted sandboxes are exempt. Right?**

No, it covers both. To use Claude Managed Agents (beta) with a cloud sandbox or with a self-hosted sandbox, your organization must be one without HIPAA readiness enabled. Moving the sandbox onto your own infrastructure does not remove that requirement. The condition is about the organization, so check it alongside the other two prerequisites: credentials for the Claude API or a cloud platform that offers Managed Agents, and the beta header on each request. Managed Agents is also not currently eligible for HIPAA Business Associate Agreement (BAA) coverage.